**My laptop runs Ubuntu 20.04, which I thought was recent enough for anything. Installing the Claude desktop app stops on unmet dependencies and mentions `libc6 (>= 2.34)`. What's going on?**

Ubuntu 20.04 is older than the Claude Desktop package for Linux (beta) supports. It ships `libc6` 2.31, and the package asks for 2.34 or newer. Whenever apt stops with `The following packages have unmet dependencies` or `Unsatisfied dependencies` and the dependency it names is `libc6 (>= 2.34)`, the age of the distribution is the cause.

The fix is to upgrade the operating system to Ubuntu 22.04 or later, or to Debian 12 or later, and then install the Claude desktop app.